**Burst refusal in cross-session messaging**

Burst refusal is a limit of Claude Code cross-session messaging, the feature that lets Claude send text from one session to another. It concerns rapid bursts of messages aimed at a single session on the same machine. Once such a burst reaches what the target session's inbox accepts, Claude Code refuses further sends, and it does so in the sending session. The refusal names the burst and tells Claude to batch the rest into one message or to wait.